**The tool input in my Claude Agent SDK stream comes in as JSON fragments. How do I put them back together?**

Accumulate them in a string yourself. With partial messages enabled, reset the buffer and record the tool name when a `tool_use` block starts, append each `input_json_delta` chunk from `partial_json` (`event.delta.partial_json` in TypeScript), and use the result on `content_block_stop` if a tool is current. Then clear the current tool. In Python:

```python
from claude_agent_sdk import query, ClaudeAgentOptions
from claude_agent_sdk.types import StreamEvent
import asyncio


async def main():
    options = ClaudeAgentOptions(
        include_partial_messages=True,
        allowed_tools=["Read", "Bash"],
    )
    current_tool = None
    tool_input = ""

    async for message in query(prompt="Read the README.md file", options=options):
        if isinstance(message, StreamEvent):
            event = message.event
            event_type = event.get("type")
            if event_type == "content_block_start":
                block = event.get("content_block", {})
                if block.get("type") == "tool_use":
                    current_tool = block.get("name")
                    tool_input = ""
            elif event_type == "content_block_delta":
                delta = event.get("delta", {})
                if delta.get("type") == "input_json_delta":
                    tool_input += delta.get("partial_json", "")
            elif event_type == "content_block_stop":
                if current_tool:
                    print(f"Tool {current_tool} called with: {tool_input}")
                    current_tool = None


asyncio.run(main())
```

If `message_stop` arrives while the tool's block is still open, the stream was cut and the input is incomplete.